**Where session budgets live and what they solve**

Session budgets belong to Claude Managed Agents, and their documentation is at platform.claude.com/docs/en/managed-agents/budgets. The need they meet is bounding the cost of a single session, which they do by placing a hard dollar cap on it. A different control, the workspace spend limit, serves as the backstop for all the cost levers on the Claude Platform, both the free wins and the tradeoffs.